**Q: When an MCP extension goes Stable, it gets switched on automatically in the SDKs, doesn't it?**

It does not. Under SEP-3392 (Extension Lifecycle, created 2026-09-25), Model Context Protocol extensions are disabled by default at every stage and require explicit opt-in. An extension that moves from Experimental to Beta, or from Beta to Stable, gains stronger stability expectations, but it remains something that you enable deliberately. SDKs also keep the autonomy that SEP-2133, the earlier SEP on extensions, gave them, and the new stages don't take that away. SEP-3392 likewise leaves the way extensions are negotiated unchanged.